**Identifying which mobile restriction changed on a role**

To tell which Claude Mobile app restriction was changed on a custom role in an Enterprise organization, read the `action` field of the role events. Block all mobile apps shows up as two values, `taint_public_mobile_apps_blocked` and `taint_managed_mobile_apps_blocked`, while Block unmanaged apps shows up as the first value alone. The events carrying this field are `rbac_role_permission_added` and `rbac_role_permission_removed` in the Compliance API, and `org_role_permission_added` and `org_role_permission_removed` in audit logs.